A snow-plowing contractor's authorization server has an admin API that answers without credentials to anyone on the internal network. The machines that run the route-planning agents are on that network. The administrator is writing her handoff note and wonders whether this belongs in it.

It does. The operator of a self-hosted Claude Managed Agents deployment needs a handoff from the authorization server's administrator as the last step of trusting the deployment for workload authorization grants, the signed JWTs traded for access tokens. The note gives four values:

1. the exact issuer URL
2. the token endpoint
3. the scope names
4. the client ID, if a client was registered

It also states whether any service on those ports, or on the ports of the MCP server that hosts the tools, trusts the deployment's network. An admin API is an example of such a service, so she checks its port and reports it.